**Two systems feed "Montréal" into our Claude project tags, and the Admin API treats them as different values. They look identical on screen. What's happening?**

The two systems are probably producing the text in different Unicode forms. The Claude Admin API's project tag endpoints (beta) compare values exactly, and the same text in two Unicode forms counts as two separate values, even when it displays the same way. Have both systems send the same form.

Case matters as well, so `Montréal` and `montréal` are also distinct values. Tag key names follow the same exact-match rule: a name that you send in `tags` has to match a tag key's `key` precisely, including capitalization. A key called `region` isn't matched by `Region`.